**Which `case` lines belong in my event switch?**

*First Claude Managed Agents client in Go. I've typed `switch event := current.AsAny().(type) {` and autocomplete is burying me in type names.*

The standard loop over the beta `StreamEvents` stream handles five concrete types, all from the `anthropic` package: agent message, agent tool use, session idle, session error and session terminated.

```go
events:
for stream.Next() {
    current := stream.Current()
    switch event := current.AsAny().(type) {
    case anthropic.BetaManagedAgentsAgentMessageEvent:
        for _, block := range event.Content {
            fmt.Print(block.Text)
        }
    case anthropic.BetaManagedAgentsAgentToolUseEvent:
        fmt.Println(event.Name)
    case anthropic.BetaManagedAgentsSessionStatusIdleEvent:
        if event.StopReason.Type != "requires_action" {
            break events
        }
    case anthropic.BetaManagedAgentsSessionErrorEvent:
        fmt.Println(event.Error.Message) // keep streaming
    case anthropic.BetaManagedAgentsSessionStatusTerminatedEvent:
        break events
    }
}
```

Tool calls paused for your decision are caught separately: before the switch, compare `current.EvaluatedPermission` with `anthropic.BetaManagedAgentsAgentEvaluatedPermissionAsk` and send a confirmation.